Some offerings that you pass along to end customers, meaning customers who use Claude through your product or platform, come with terms for your organization to accept. In the context of Claude API user profiles, one such offering has a set of terms under its own name and a dedicated path for organizations that accept them and extend it to their customers. That offering is Enterprise Frontier Safeguards (EFS), and the terms are the EFS terms.